**`beta` on the Foundry and Bedrock Mantle clients (Anthropic PHP SDK)**

`beta` was added to two of the Anthropic PHP SDK's clients, the Foundry client and the Bedrock Mantle client, in version 1.24.0 on 2026-12-21. This was a change to the SDK's clients. On the API side, version 1.24.0 also added support for Academy enrollments, so PHP code that needs either addition looks to that release.